**Setting up OpenShell 0.1.2's docker driver: image name and TLS**

The openshell-policy reference in anthropics/claude-quickstarts reports two setup findings for NVIDIA OpenShell 0.1.2's docker driver. Bare image names are pulled: `--from shs-openshell-policy` resolves against OpenShell's community registry and fails, so the image is named `localhost/shs-openshell-policy:latest`. With gateway TLS turned on, the driver needs `guest_tls_ca`, `guest_tls_cert` and `guest_tls_key`, which give the client certificate that each sandbox's supervisor presents.